# Worked example: removing a Claude Tag channel and setting it up again

A team manages a Slack channel with the `anthropic_beta_claude_tag_slack_channel` resource from Anthropic's public beta Terraform provider. The configuration has the two required arguments: `slack`, with Slack's `channel_id` and `workspace_id` for a workspace that the organization owns, and `settings`, with the channel's own settings. Claude is on, and the team wants the channel removed from Claude Tag.

A direct destroy is refused, because `deletion_protection` defaults to `true` and blocks both destruction and replacement. The team first applies `deletion_protection = false`, along with `enabled = false` since Claude is on in the channel (the IDs are samples):

```terraform
resource "anthropic_beta_claude_tag_slack_channel" "example_beta_claude_tag_slack_channel" {
  slack = {
    channel_id   = "C0456EFGH"
    workspace_id = "T0123ABCD"
  }
  settings = {
    enabled      = false
    instructions = "Keep replies short."
  }
  deletion_protection = false
}
```

After that apply, the destroy can proceed. It removes the channel from Claude Tag together with the sessions and memory it had. The same preparation would have been needed to edit `slack`, since that argument cannot be updated in place and a change to it destroys and re-creates the resource.

Later the team sets the same channel up again. Its read-only `id`, which starts with `slch_`, is now a different value, because a channel that is removed and set up again receives a new identifier. The old one keeps returning 404, and the new one is found by looking the channel up by its Slack identifiers. Apart from removal, an `id` holds steady while a channel is set up, with one exception: a channel that is not configured can get a new one.